A QA engineer has an agent on the Claude API clicking through a web checkout. The first steps are cheap, but step twenty costs far more than step two, although each action is equally simple.

This is how a multi-turn agent behaves when its history is left alone. Most of its tokens are a means to an end: a screenshot taken to decide where to click next, or a thinking block that reasons its way to a tool call. These intermediate tokens accumulate in the input of every subsequent turn, and cost compounds with them. A screenshot from step three is still in the input at step twenty.

Agent-loop efficiency is the name for keeping that growth bounded. To see the growth, the engineer can add up `input_tokens`, `cache_read_input_tokens` and `cache_creation_input_tokens` from each response's `usage` and compare the totals turn by turn.